Amara is building an admin screen that shows Claude models ten at a time, with Next and Back buttons. Next works. For Back, she has been caching every page the user visited in browser memory.

That cache isn't required, because the Claude API's List Models endpoint (`GET /v1/models`) can page backward. Each response contains `first_id`, the first ID in its `data` list. Sent as the `before_id` query parameter, it acts as a cursor, and the API returns the page of results immediately before that object.

```bash
curl "https://api.anthropic.com/v1/models?limit=10&before_id=$FIRST_ID" \
    -H 'anthropic-version: 2026-10-21' \
    -H "Authorization: Bearer $ANTHROPIC_API_KEY"
```

`$FIRST_ID` stands for the `first_id` of the page currently on screen. Its type is string or null, so Amara's Back handler should cover the null case.